A finance partner for an engineering group receives a request to fund a rewrite of a very large codebase. He remembers such projects costing millions and asks whether AI has made them free, or whether a business case is still required.

Anthropic's code migration guide of July 16, 2026 says the answer lies in between. Million-line migrations no longer cost $3 to $4 million in engineering resources over a four-year project. They still cost tens to hundreds of thousands of dollars or more to execute, so a justifiable business case is still needed. The bar has dropped, though: the case no longer has to be existential. According to Anthropic, a year of memory-bug patches in the changelog, or one chronic bottleneck, can now justify the work. He can ask the team to point to a problem of that kind.